**Where `/effort` saves its choice**

The `/effort` command in Claude Code, run as `/effort low`, `medium`, `high` or `xhigh` in an interactive session on your machine, saves the level for the active model under the `modelSettings` key. It does not write `effortLevel`, the key that holds a default level; before v2.1.251, it did. When one settings file contains both a model's saved level and `effortLevel`, Claude Code uses the saved level for that model. Some interactive picks apply to the session only, and the command's message reports which case occurred.